**Do I need a Claude Console login to configure EFS for Bedrock?**

*We call Claude through Amazon Bedrock. I've been asked to get Enterprise Frontier Safeguards going, so I figured step one is finding whoever administers our Claude Console. Yes?*

Go to AWS instead. For Amazon Bedrock, Enterprise Frontier Safeguards (EFS) is neither requested nor configured in the Claude Console: AWS is the route for getting access, and it is the route for setup as well. The steps are in AWS's setup guide at https://docs.aws.amazon.com/bedrock/latest/userguide/anthropic-efs-enterprise-data-controls.html. Two cautions apply as you work through it. EFS on Bedrock is in beta, and it isn't live until you've connected your own Amazon S3 bucket, whatever status Bedrock displays.